**The flagging step of a Claude Tag audit**

Flagging is the final step of a full audit with the Claude Tag API, which is in beta and available only to Claude Enterprise organizations. Once channel settings and Bundle attachments are collected, the auditor marks whichever settings and access the organization's policy forbids. Two examples are an unapproved Slack channel where Claude is on and a guest policy of `allow`.